Questions in plain language is a Claude Enterprise analytics feature that lets admins ask about their data in ordinary wording. Anthropic's example is asking which teams doubled their usage this month. The answer comes back as charts, and the admin can export them. The feature was announced with the other analytics and cost controls for Claude Enterprise, including spend alerts and the Claude Code value and usage tabs.